**Maintaining the members of a Zoom Phone private directory**

Adding people to a Zoom Phone private directory, editing a member and removing a member are write, update and delete actions on the singular resource `private_directory_member`. Listing the members uses a different, plural resource name. The granular OAuth scopes reference in the Zoom plugin (anthropics/knowledge-work-plugins) gives that read scope as `phone:read:list_private_directory_members`, and all four scopes end in `:admin` or `:master`.

```
phone:write:private_directory_member:master
phone:update:private_directory_member:master
phone:delete:private_directory_member:master
phone:read:list_private_directory_members:master
```